Visits to Paula's recipe site have fallen and she cannot tell where the loss came from. A friend suggests that slow pages might be involved, which gives her a second thing to check.

The Windsor.ai for Web Analytics plugin for Claude has a slash command for each check. To locate the loss she runs:

```
/find-traffic-drop
```

This finds the channel, source or landing page behind a drop in sessions or organic clicks, which are clicks from unpaid search results. To look at speed she runs:

```
/page-speed-check
```

It returns Core Web Vitals, a set of page performance measures, and the performance score for the site's top landing pages, taken from PageSpeed Insights. The first command tells Paula where the drop sits, and the second shows how her main entry pages perform.